`network.allowedDomains`, the list of permitted network destinations in Anthropic Sandbox Runtime (srt), accepts IPv6 literals only when they are bracketed in RFC 3986 style. An entry containing several colons without brackets is rejected as ambiguous, since a string like `2001:db8::1:443` is a valid address in its own right.

```json
{
  "network": {
    "allowedDomains": ["[::1]", "[2001:db8::1]:443"],
    "deniedDomains": []
  }
}
```